Two AWS-related platforms differ in what they allow when one Claude agent coordinates others in a session. Amazon Bedrock accepts `coordinator` as its sole `multiagent` type, lacks `multiagent_20261001`, and has no advisor models. Claude Platform on AWS is listed without that restriction, as are the Claude API and Claude Models on Google Cloud (Anthropic managed). On all four, the feature is the multiagent orchestration beta of Claude Managed Agents, whose beta header is `managed-agents-2026-04-01`.